**People can overwrite the Claude Tag `reply_mode`**

`reply_mode` sets how Claude takes part in a Slack channel, and the Claude Tag API (beta, Claude Enterprise organizations only) isn't its only writer. When a person chooses a mode in Slack or in claude.ai, that choice replaces the value stored for the channel. This holds even in Claude Tag read-only mode. A channel stored as `{"type": "mention_only"}` through the API can therefore hold another mode, such as `{"type": "automatic"}`, on a later read.